A trade reporter writing about how software firms pick an AI supplier wants to know whether a vendor's values ever figure in the choice. GitLab's selection of Claude gives him a case to cite. Anthropic's Claude Enterprise case study on GitLab says GitLab was impressed with Anthropic's commitment to data privacy and user protections.

The case study also supplies a quotation from Taylor McCaslin, GitLab's product lead for AI and ML tech: "We agree with Anthropic's focus on alignment, trust, and safety, that all felt incredibly aligned and ready for business at scale." The reporter can attribute that judgment to McCaslin and note that it appeared in a customer story that Anthropic published about GitLab's adoption of Claude for Work.